**Dynamic workflows beta: four steps**

Dynamic workflows, released in beta for Claude Managed Agents on October 9, 2026, let an agent write a program that runs many agents in phases. Using the beta involves four things:

1. Send the `managed-agents-2026-04-01` beta header.
2. Set the agent's `multiagent` field:

```json
{"type": "multiagent_20261001", "workflows": {"type": "enabled"}}
```

3. State in the agent's system prompt when it should start a run.
4. Follow each run through `workflow_run.*` events on the session's event stream.